**My Claude API call returned "The block is bound to a different conversation." Where do I start looking for what I broke?**

Look at everything that comes before the first block the API names. A thinking block fails the prefix check when the content ahead of it has changed since Claude produced it, so your code's edit sits earlier than that block.

Read the whole 400 message too. Where the API can tell, it says what differs: `system`, `tools`, the first message or block that doesn't match, content that is missing or new, or an earlier thinking block that is absent or out of order. Treat that sentence as a hint for a person debugging. Its wording can change, so don't have code match on it.